**Default value of `marketplace` in the `install-plugin` URL**

The `marketplace` query parameter of the Claude Code VS Code extension's `install-plugin` URL can be omitted. When it is, it defaults to `anthropics/claude-plugins-official`, Anthropic's official marketplace. These two links to the `code-review` plugin therefore target the same marketplace, one by default and one explicitly. The `plugin` parameter stays required in both.

```text
vscode://anthropic.claude-code/install-plugin?plugin=code-review
vscode://anthropic.claude-code/install-plugin?plugin=code-review&marketplace=anthropics/claude-plugins-official
```